**Q: I generated a key in the Claude Console, but the Claude Tag API won't take it. Where am I supposed to get one, and can any admin do it?**

Keys made in the Claude Console don't work with the Claude Tag API, which is in beta for Claude Enterprise organizations. What you need is an Enterprise Admin API key, and it comes from claude.ai.

Your organization's primary owner is the person who creates it. They go to **Organization settings > API** in claude.ai, the API settings page at https://claude.ai/admin-settings/api-access. Ask them to include the `read:claude_tag` scope, the `write:claude_tag` scope, or both, since those are the only scopes that give access to Claude Tag endpoints.